**Briefing: PDF Viewer in the Claude marketplace**

PDF Viewer is a connector listed in the Claude marketplace on claude.com, at the address `https://claude.com/marketplace/plugins/pdf-viewer-connector`. The listing has an "Add to Claude" link, which opens in a new tab.

*What it is.* The listing's one-line summary reads: "Demo PDF viewer that renders PDFs from allowed URLs like arxiv.org". The longer description calls it a "Demo interactive PDF viewer". Both lines label the connector a demo, and both describe the same job, which is rendering PDF documents.

*Where its documents come from.* PDF Viewer doesn't render a PDF from just any web address. It works from a limited set of allowed URLs, meaning addresses that the viewer is permitted to load documents from. The listing names arxiv.org as an example of an allowed URL, introducing it with "like" in the summary and "e.g." in the description.

*Why the limit exists.* The listing explains the restriction in three words, "for security reasons". The narrow range of addresses is therefore a stated part of how the demo works.

*What tool it provides.* Under its Tools heading, the listing has a single entry, `display_pdf`. The name is written in lowercase, with an underscore between the two words, and no other tool appears beside it.